Windows users at Rafael's marketing agency have signed in to Claude Desktop on 3P without trouble for weeks. When the design team joins on Macs, their sign-in fails with `AADSTS50011`.

The agency signs in through the OS identity broker, the operating system's own Microsoft Entra sign-in component, and the Entra app registration needs the broker redirect URI for each platform it deploys to. `AADSTS50011`, like `AADSTS900971`, means that the platform's broker redirect URI is either missing from the registration or doesn't exactly match the required value. Rafael opens the app registration that the feature signs in against and goes to **Authentication → Mobile and desktop applications**. If the macOS broker redirect URI isn't listed, he adds it. If it is listed, he compares it character by character with the required value and corrects it.